The `user_provided_template` field in `waypoints/intervention_metadata.json` is the first thing checked when Step 2 of the clinical-trial-protocol Claude Code skill (Anthropic's anthropics/healthcare repository) selects a protocol template. If `user_provided_template.provided` is `true`, the user already supplied a custom template in Step 0. Claude is told to verify that the file at `user_provided_template.file_path` exists and is readable. If it is valid, Claude uses it, displays "✓ Using custom template: [file_name]", and records:

```
"protocol_template": "[user_provided_template.file_path]"
"template_source": "user_provided"
```